**Leaving a background session while its loop continues**

You can step away from a Claude Code background session and leave a self-paced `/loop`, where Claude picks the interval, waiting for its next run. That iteration still begins on time. To do this, wait until Claude is idle, make sure the prompt is empty, and press `Ctrl+C` twice to detach. The behavior needs v2.1.295 or later. If the loop should end rather than continue, hit `Esc` first and detach afterward.